**Cross-case metric**

A cross-case metric scores eval cases in relation to one another, as pairwise ordering and ranking do, so it fragments inside a slice of the data. When a Claude-powered app is hill-climbed on such a metric, the data is left unsplit. Every round scores the whole set, reps (repeated runs of each prompt) tighten the noise, and the analyzer that proposes changes reads a few targeted failure transcripts in place of a fixed slice. Small eval sets get the same treatment.